**I've been budgeting a refused request and its fallback as one call, priced at the first model's rate. Is that estimate safe?**

It isn't. On Claude Platform, retrying a refused request on another model, called the fallback model, is a separate charge. The retry is priced at the fallback model's rates, not the rates of the model that declined, and it is added to any charge for the refusal.

Budget two parts. The first is the refusal, which may be billed or not depending on its category and on whether the model produced output. The second is the retry. If Claude Opus 5.5 declines and Claude Opus 4.8 answers, the retry uses Claude Opus 4.8 prices, on top of whatever the Claude Opus 5.5 refusal cost.